A freelance engineer is helping a client whose real-estate chat assistant seems to lose earlier reasoning on Claude Haiku 5.5. The client sends over captured Claude API requests, and the engineer plans to resend them using the key from her own company's account.

That run would teach her nothing about the client's app. The test targets preserved thinking, the check that binds each `thinking` block to the system prompt, tools and messages before it. A capture replayed with another organization's key is not diagnosed. The detail in the unpublished `anthropic-thinking-prefix-mismatch` header, such as the pattern and changed path, is given only for blocks that the requesting organization created.

She needs an API key from the same organization that produced the capture. A dedicated key or workspace inside the client's organization is ideal for running `drop_block_probe.py`, the script that replays captures.